**Someone's manual edit to Claude's Slack settings disappeared after a deploy. Why?**

A teammate changed a channel setting by hand, outside Terraform. We manage that channel with the `anthropic_beta_claude_tag_slack_channel` resource, and after the pipeline ran, the old value was back. Bug?

**Answer:** That is expected. Terraform reverts manual edits to Claude Tag settings: the next `terraform apply` undoes most changes made outside Terraform. A resource declares the complete settings of its Slack channel or workspace, so a change that should last belongs in the configuration file.

If you would sooner block hand edits than overwrite them later, use Claude Tag read-only mode, which stops most manual edits before they happen. Anthropic's Terraform provider works through the Claude Tag API, a beta available to Claude Enterprise organizations only.